For a budget meeting, Lena wants one slide on what an automated bug fixer for her e-reader app might cost. She planned to mix Anthropic's numbers with scores copied from the public SWE-bench Pro leaderboard.

Those don't belong on one chart: Anthropic's results come from a subset whose scores are not comparable to the public leaderboard. They are priced as a customer is billed, at the effort level shown:

| Model | Effort | Solved | Per solved task |
| --- | --- | --- | --- |
| Claude Sonnet 5.5 | `high` (default) | 87.6% | $0.11 USD |
| Claude Opus 5.5 | `low` | 87.4% | $0.12 USD |
| Claude Opus 5.5 | `medium` (default) | 92.8% | $0.22 USD |
| Claude Fable 5.1 | `high` (default) | 92.3% (a single run) | $1.19 USD |

Lena can compare these rows with each other, then measure the same unit on her app's own bugs.